With an API key stored in the `ANTHROPIC_API_KEY` environment variable, one curl command retrieves the first page of an organization's Workspaces from the Claude API:

```bash
curl https://api.anthropic.com/v1/organizations/workspaces \
    -H 'anthropic-version: 2026-10-21' \
    -H "Authorization: Bearer $ANTHROPIC_API_KEY"
```

The key follows the word `Bearer` in the `Authorization` header. Sending `anthropic-version` is not required here, though the command includes it. The operation being invoked is List Workspaces, `GET /v1/organizations/workspaces`.